Claude has just sorted an online accounting service's customers into three behavioral personas, and the company's growth lead now faces a harder question: with one quarter of engineering time, which group deserves it? A follow-up prompt in the same Claude conversation turns the persona analysis into a product decision. He can ask:

```
Which segment represents the biggest revenue opportunity if we optimized the product experience for them? Walk through what we'd need to change.
```

Claude then works from the customer persona analysis to identify which segment to focus on and which specific product changes would improve that segment's experience and increase the value it gets from the product. The growth lead gets a target group and a list of changes to take into planning.